**`user.mcp_elicitation_response` (Amazon Bedrock, beta)**

`user.mcp_elicitation_response` is the Send Events entry that answers an `agent.mcp_elicitation` event in a Managed Agents session on Amazon Bedrock. Its `mcp_elicitation_id` is that event's id, 1 to 128 characters and starting with `sevt_`. Its `response` is an object with `type` set to `accept`, `decline` or `cancel`. The application must send it while signed in as the person who created the session. An id that matches no such event in the session fails with a 400 error, and if the error has details, `error.details.error_code` is `mcp_elicitation_not_found`.

```json
{
  "type": "user.mcp_elicitation_response",
  "mcp_elicitation_id": "sevt_...",
  "response": {"type": "accept"}
}
```